**Worked example: shaping a pilot channel with Claude Tag's Configure page**

A reporting team has added Claude Tag, Claude working in Slack, to its pilot channel. Priya is in the channel and also belongs to the company's Claude organization, which is what lets her adjust how Claude Tag behaves there.

She starts from one of Claude's replies. Every reply ends with a footer, and because this channel isn't Grid-shared, the footer's Configure link opens a page for the channel. The page has two levers: the `How Claude participates` choice and `Channel instructions`.

Priya writes the instructions first. They are standing guidance that Claude Tag reads in every session in this channel, and they outrank channel memory. Hers cover tone, scope, what to route to a human, and what never to touch:

```
Keep answers short and cite the dashboard you used. Only take on
reporting questions for this team. Route anything about customer
contracts to a human. Never touch production configs.
```

Next she changes `How Claude participates`, knowing the choice applies to everyone's threads in the channel. A teammate with no place in the Claude organization could have made the same change by telling Claude Tag in the channel. An Owner or a Claude Tag admin could have made it on the channel's page in Organization settings.

Later, `Channel member edits` is set to `Block`. Priya can no longer change `How Claude participates` on the Configure page, and when she asks in Slack, Claude Tag declines, as it would for anyone. The channel manager assigned to the channel can still change it on the Configure page.